`order_by` and `order` set the sorting of Get Chat Project Usage in the Claude API (Claude Enterprise, `read:analytics` scope). `order_by` supports only `project_id`, which is also the default, and another value returns 400. `order` takes `asc`, the default for that sort column, or `desc`. Sending `order_by`, or `order` without `order_by`, returns 400 if the request also has `group_by[]` or a filter on `rbac_group_id` or `user_id`.

```
GET /v1/organizations/analytics/apps/chat/projects?order_by=project_id&order=desc
```